Filtering a Claude Enterprise organization's per-user cost by RBAC group depends on membership at the time of use: the user must have been in at least one of the named groups on the UTC day the usage happened. Any usage lacking group attribution is excluded from such results. On the legacy `GET /v1/organizations/analytics/user_cost_report`, the groups are listed in `rbac_group_ids[]`, which holds as many as 100 bare group UUIDs or tagged `rbac_group_...` IDs.